**Q: A teammate said I can type /ship in Claude Code when I'm done with a change. What happens if I do?**

The `/ship` command was announced on November 23, 2026, alongside Claude Ship, as rolling out in Claude Code. When a change is finished, Claude opens the pull request, reviews it, and works on feedback and failing checks while your session stays open. Two limits apply. The work on feedback and checks continues while the session is open, and monitoring isn't available on native Windows. Running `/ship` counts as regular Claude Code usage.